A law school clinic supervisor who wants a lasting record of how student-facing skills should behave in one practice area ends up with a single markdown file, named for that area:

```
~/.claude/plugins/config/claude-for-legal/legal-clinic/guides/<practice-area>.md
```

The back-and-forth that precedes the file serves only as the interview, and the saved guide is the real artifact. When no `guides/` folder exists yet, one is created first. The tool that does this is the `build-guide` skill, run as `/legal-clinic:build-guide`, from the legal-clinic plugin in Anthropic's claude-for-legal repository.